**Q: I want to add a range like `>=1.4` on a dependency that's distributed as an archive, but its `plugin.json` has no version field at all. Will Claude Code just let it through?**

It won't. For a plugin dependency with an `npm`, `archive`, or `command` source, Claude Code compares your constraint with the `version` in that dependency's `plugin.json`. A manifest that sets no version satisfies no constraint, so the load-time check fails and your plugin is disabled.

Get a version into the dependency's manifest first. For a dependency named `audit-logger`:

```json
{
  "name": "audit-logger",
  "version": "1.4.0"
}
```

After that, add the constraint to your own plugin's `dependencies` array.